Time savings from AI in software development were not confined to writing code, according to what organizations reported. Code generation, documentation, and code review and testing each came in at 59%, while planning and ideation came in at 58%, so the savings covered the whole development lifecycle. These self-reported results belong to the Anthropic and Material survey of over 500 technical leaders behind the 2026 State of AI Agents Report.